To work out which security findings matter, attendees of one Anthropic workshop produce a short threat model. The method is an interview: they have Claude ask them questions and write the draft. Anthropic calls this exercise "Threat model first," and it comes before the "Find and fix" exercise on the agenda of "Cyber at the Frontier, Level 1."